**Honestly, I haven't thought about interview rounds at all yet. Does that leave the job-post-builder skill stuck?**

It doesn't. When you don't yet know your interview process, the job-post-builder skill in Anthropic's Small Business plugin tells Claude to suggest a sensible default based on the level of the role and the size of the company. Claude must then confirm that suggestion with you before proceeding. The skill's role intake describes two defaults: one for a business under roughly 25 people, and another for a mid-senior individual-contributor role at a larger company. Settling the process matters because the interview guide is organized by stage, with a question set for each.